To let Claude look up nonprofits and foundations, an individual user on a paid Claude plan opens Settings and then Connectors. The next move is to choose Browse connectors, search for Candid, and select the result. Following the instructions that come next enables the Candid connector, which is the beta integration between Claude and Candid's nonprofit and philanthropic data.